**Q: With Claude both drafting and trying out my Agent Skill, what's my own job in the loop?**

You supply the domain expertise. Iterative development of an Agent Skill works because three parties each contribute something different.

Claude A, the instance that helps design and refine the Skill, identifies what an agent needs. Claude B, an instance with the Skill loaded, reveals gaps through real usage. You know the subject matter, such as the table names, the field definitions and the rule that test accounts must be excluded from a BigQuery analysis. You also observe Claude B and bring those insights back to Claude A.

With the roles divided this way, refinements to the Skill are based on observed behavior instead of assumptions.